Mariam Shrestha maintains an internal dashboard, and one of its rows holds an ID for a label category her company set up in claude.ai for sorting projects. She wants to pull the details for that one entry without fetching anything else.

The Claude API's Get Project Tag Key endpoint does this. It returns a single project tag key, meaning one tag key the organization defined in claude.ai:

```
GET /v1/organizations/apps/project_tag_keys/{project_tag_key_id}
```

Mariam puts the stored ID, which begins with `tkey_`, into the path. The call needs an organization-level Admin API key with the `read:project_tags` scope and the beta header `anthropic-beta: ce-project-tags-2026-10-09`. This endpoint belongs to the Admin API for project tags, which is in beta for eligible Claude Enterprise organizations.